**Request hook exit code 3**

Exit code 3 makes a request hook, the `request` executable of Claude Code's self-hosted Agent Proxy, answer the request itself. The proxy sends the hook's standard output to the session byte for byte as the whole response and then closes the connection. It adds nothing and checks only that the output isn't empty, so the hook has to write a complete HTTP/1.1 response.

```sh
printf 'HTTP/1.1 200 OK\r\nContent-Length: 3\r\n\r\nok\n' || exit 1
exit 3
```